Two engineers disagree over lunch. One duplicated FFmpeg 7.0.2 byte for byte; the other adapted part of it into her own tool. Have both of them changed it in the license's sense? The GNU General Public License version 3, which the third-party notices of the GitHub repository anthropics/skills reproduce for FFmpeg 7.0.2, defines the word.

To "modify" a work means to copy from or adapt all or part of it in a fashion requiring copyright permission, "other than the making of an exact copy." The result is called a "modified version" of the earlier work or a work "based on" it. An exact duplicate is thus not a modification, while an adaptation requiring copyright permission is.

Both results can still be a "covered work," defined as either the unmodified Program or a work based on the Program. "The Program" means any copyrightable work licensed under the GPL.